**I maintain a shared library that several teams call with different Compliance Access Keys. When must it send `organization_id` on plugin and connector reads?**

Always send it for a key that has no organization of its own: the query parameter is mandatory on every Plugins API and Connectors API read with such a key. Its value is a linked organization's UUID or its `org_`-prefixed ID. A key restricted to one organization reads only that organization, so the parameter won't take it elsewhere. A key that covers the parent organization defaults to the linked organization it was created in. All of these reads need `read:compliance_org_data` while the Compliance API is on. The Connectors API is in beta for Claude Enterprise organizations and unavailable with HIPAA readiness enabled.